**Q: I heard Insight Health used Claude Tag for more than engineering work, even things like contracts. True?**

True. For the three months before Anthropic's September 14, 2026 article on healthcare organizations, Insight Health ran Claude Tag (beta), which brings Claude into Slack as a teammate, in its engineering and support channels that were free of protected health information (PHI). There it investigated production alerts, filed and de-duplicated tickets, reviewed pull requests (PRs), and carried context from one thread to the next. Beyond incidents, the team also used Claude Tag for hiring, vendor negotiation prep, contract reviews, and general business operations. The contract reviews involved checking terms against call transcripts.